While filling in a disclosure form, a robotics developer mentions that she described her gripper mechanism in a public blog post "about five months ago." The patent coordinator wants to know whether this can sit in the queue until the next quarterly review.

It should not, according to `/ip-legal:invention-intake`, a skill in the ip-legal plugin of Anthropic's claude-for-legal repository. On its public disclosure and bar-date screen, an invention publicly disclosed within the last 12 months is marked 🟡 "Clock is running". The US one-year clock is running, and foreign rights may already be lost. The skill treats the case as urgent and gives two actions: confirm the disclosure date, and route to filing immediately. The coordinator therefore replaces "about five months ago" with the post's exact date and sends the matter on at once. The skill also flags such an output **time-sensitive** at the top.